Before lunch, a technical writer set a background agent in Claude Code to check every link in a large manual. An hour later it seemed to have made no progress. She couldn't tell whether it had hung, and she was about to stop it and start over.

The agent panel answers that question. A background agent is one that works on its task while you do something else, and Claude Code 2.1.359 (January 5, 2027) improved what the panel reports about it. An agent that is waiting for a usage limit says so, and so does one that has been retrying for a minute. In both cases it also says when it tries again. The writer can look at the agent panel, see whether her link checker is waiting on a limit or retrying, and note the time of its next attempt before deciding to stop it.